**Revoke active sessions on a Claude Tag AWS role**

**Revoke active sessions**, an option on the role in IAM, cuts off Claude Tag's access before its temporary credentials expire, but it must come second. First stop new sign-ins: either change the role's trust policy so it no longer accepts Claude's tokens, or remove the connection by clicking **Remove** in the role's row of the **Cloud roles** table and then **Remove role**. Wait about a minute for the change to take effect, then revoke. Skipping the first step means Claude signs in again and obtains fresh credentials.